A general counsel overseeing dozens of lawsuits, most run by outside firms, notices that his tracking notes are months out of date. Nobody on the team writes updates because doing so takes too long, and the notes that do exist ramble.

The `matter-update` skill in the litigation-legal plugin of anthropics/claude-for-legal states its purpose in terms of this problem: "The portfolio only stays useful if it stays current." Its aim is to make logging an update cheap, which it describes as "two minutes of structured capture, no freeform drift." In practice Claude asks for an event type, a date, a one-paragraph summary and any log field changes, then appends a dated entry to the matter's history file and refreshes the matter's row in the log.